# Four Metric Mismatches Compared

A metric mismatch occurs when reviewers judge a project by criteria that do not suit it. Phase 6, "Avoiding Metric Mismatch," of the Optimization Function Selection reference names four common cases. That reference belongs to the scientific-problem-selection skill in Anthropic's bio-research plugin. It scores basic science on how much was learned and how general the object of study is, and it scores technology development on how widely a tool will be used and how critical it is. In both frameworks, a high score on either axis is enough.

| Mismatch | Situation | Underlying problem | Recommended response |
|---|---|---|---|
| Basic science judged as technology | Reviewers of fundamental biology ask "How widely will this be used?" | Technology metrics are being applied to basic science. | Frame the work explicitly as basic science and lead with: "This updates our understanding of [fundamental process], which is conserved across [many systems]." |
| Technology judged as basic science | Reviewers of a tool ask "How much did we learn about biology?" | Basic science metrics are being applied to technology. | Frame the work explicitly as technology development and lead with: "This enables experiments that are currently impossible, which [X] labs need for [Y] applications." |
| Within-category confusion | The basic science is specific but deep, and reviewers want broad generality. | Reviewers think both axes are required, rather than either/or. | Acknowledge: "While this may not be universal, the depth of mechanistic insight scores highly on the learning axis." |
| Time horizon mismatch | The research is long-term and fundamental, and reviewers want immediate impact. | Value systems differ about when impact should materialize. | State the time horizon explicitly and give historical examples of similar timelines. |

The first two cases mirror each other. In the third, the framework is right but its either/or rule is misread.